DNS, TCP and TLS failures in the output of `doctor`, the tunnel client's diagnostic command for Claude Enterprise MCP tunnels, mostly point at the firewall. After a DNS or TCP failure, compare your firewall rules with the outbound connections that the tunnel stack makes. After a TLS failure, check the firewall as well, with one exception: where a forward proxy intercepts TLS, apply the fix for `certificate signed by unknown authority`.